A freelance marketplace's payout tool accepts four fields from the agent: payout ID, amount, bank account and an "approved" flag. A reviewer notices that the agent supplies both the permission and the destination of the money.

The agent runs in Claude Managed Agents with async tools (beta, header `managed-agents-2026-04-01`), calling tools from scripts. When a custom tool takes a risky step, fill your approval records from the approver, not from anything that the agent sends, and take the step's values from your own records too. The tool shrinks to one input, as in this Python application code:

```python
def send_payout(payout_id):
    record = payouts[payout_id]       # your own records
    if payout_id not in approved_ids: # written by the approver's screen
        return "Not approved yet"
    pay(record["payee"], record["amount"])
```

A refund tool follows the same pattern: accept only the refund's ID and look up the payee.